Variant ids in Claude Commerce Agents, Anthropic's anthropics/commerce-agents repository, have no field of their own: a variant's id goes wherever a product or listing id goes. Families (records with options) and their variants share one id namespace, so a backend should prefix the family id whenever a parent's platform id could equal a child's. Search matches option values in addition to attributes, which lets a filter such as size = king work. It returns families, except that a backend that has resolved every option from the query may return the variant.